# Design sketch: keeping a history of connector request blocks

**Problem.** A Claude Enterprise administrator wants a weekly report of which connectors became blocked from member requests and which were unblocked.

**Rejected: derive it from the Activity Feed alone.** Block changes surface as `admin_connector_request_resolved`, the same activity used for ordinary decisions, and it doesn't say that a block was involved.

| What happened | `decision` | `resolved_count` |
| --- | --- | --- |
| A key approved a request | `approved` | Waiting members answered |
| A key or an owner denied a request | `dismissed` | Waiting members answered |
| A block was set | `dismissed` | Waiting members answered |
| A block was removed on its own | `approved` | `0` |

A new block and a plain denial share the same decision value.

**Chosen: compare block lists over time.** The job calls `GET /v1/organizations/connector_request_blocks`, which returns the connectors that the organization has blocked from requests, stores the result and compares it with the previous run. `GET /v1/organizations/connector_request_blocks/{directory_connector_id}` checks a single one. Both belong to the Admin API's Connectors API, in beta for Claude Enterprise and unavailable with HIPAA readiness enabled, and both need `anthropic-beta: ce-connectors-2026-09-16`.

**Credentials.** A Compliance Access Key with `read:compliance_org_data` covers these reads while the Compliance API is on. That key can't set or remove blocks, or approve or deny requests. Those writes take an Enterprise Admin API key with the write scope for connector requests.

**The feed as supporting evidence.** Writes by such a key are recorded in the key's organization, with the key as an `api_actor`. Reading them requires `read:compliance_activities` or `read:org_audit`. The job's polling adds no noise, since reads aren't recorded, and a write that changes nothing leaves no entry to match.